Taking away an installation setting from an organization-owned Plugin is done in the Claude API with a `DELETE` request. Such settings state which members the Plugin is for, and the request removes the Plugin's own setting at one of two scopes: the whole organization, or a single RBAC Group.

```
DELETE /v1/organizations/plugins/{plugin_id}/installation_settings/{target}
```

The name of this endpoint is Remove Plugin Installation Setting.